Jin is documenting his platform team's self-hosted Claude Code runners for a handover. The hosts are configured differently from one another, and he wants to note which of those host choices the runner passes along to Anthropic.

The Claude Code release of December 4, 2026, version 2.1.337, changed self-hosted runners to tell Anthropic's service about three situations on their host:

- The host asks for another model provider.
- The host defaults to plan mode or to accept edits mode.
- The host bans auto mode in its managed settings.

Jin goes through his hosts with that list. The host whose managed settings forbid auto mode falls under the third case, and the one that starts sessions in plan mode falls under the second. In his notes he records that runners on 2.1.337 report both of these to Anthropic's service.